Switching off hook-based folder creation for Claude Desktop SSH remote sessions also switches off hook-based folder removal. An administrator might list `EnterWorktree` under `disabledBuiltinTools` in Claude Desktop's configuration to cover all hosts, or set `disableAllHooks` in a single host's Claude Code managed settings. The second route calls for the "Add a key to Claude Code managed settings" procedure, since Claude Desktop's policy and sandbox can be replaced by new managed settings. Either setting stops the host's `WorktreeCreate` hook and, with it, the `WorktreeRemove` hook.